While scanning logs from a Node.js service, an on-call engineer finds an unfamiliar warning about a tool being left out of a list. The service uses the TypeScript Claude Agent SDK with an in-process MCP (Model Context Protocol) server created by `createSdkMcpServer()`, and he wants to know how to read the message.

The warning has code `CLAUDE_SDK_MCP_TOOL_SCHEMA_UNCONVERTIBLE` and begins with this text:

```text
Tool "<name>" on SDK MCP server "<server>" was left out of the server's tool list, because its input schema cannot be converted to JSON Schema
```

The opening identifies both the affected tool and the server it belongs to. The remainder gives the conversion error's message, when that error has one, and then says what to check and change. He passes the full warning to the tool's author. TypeScript Agent SDK versions before v0.3.286 did not emit this warning.